# Decision Guide: Setting Up Claude Code in GitHub Actions

Four questions settle the main choices around the Claude Code Base Action (`anthropics/claude-code-base-action`), the GitHub Action that runs Claude Code in a workflow.

**Is tagging @claude in issues and pull requests all that is needed?**
If so, skip the base action. Its README sends people who want @claude tagging out of the box to the Claude Code action and GitHub app, `anthropics/claude-code-action`.

**Will the workflow process untrusted input?**
Issues, fork pull requests and external comments are the cases the README names. A workflow that handles such input should use `anthropics/claude-code-action` in place of the base action. That action is the supported path for these scenarios: it checks actor permissions, and in PR contexts it restores project configuration from the base ref.

**Should the system prompt be custom, or the default plus additions?**
Both are flags in the base action's `claude_args` input, which passes arguments to the Claude CLI. To set a custom system prompt, use `--system-prompt`:

```yaml
claude_args: |
  --system-prompt "You are a senior backend engineer. Focus on security, performance, and maintainability."
  --allowedTools "Bash(git:*),Read,Glob,Grep"
```

To append text to the default system prompt, use `--append-system-prompt`:

```yaml
claude_args: |
  --append-system-prompt "After writing code, be sure to code review yourself."
  --allowedTools "Bash(git:*),Read,Glob,Grep"
```

**Is the available credential an OAuth token rather than an API key?**
The base action accepts an OAuth token instead of an API key through `claude_code_oauth_token`:

```yaml
- name: Run Claude Code with OAuth token
  uses: anthropics/claude-code-base-action@beta
  with:
    prompt: "Update dependencies"
    claude_args: '--allowedTools "Bash(git:*),Read,Glob,Grep"'
    claude_code_oauth_token: ${{ secrets.CLAUDE_CODE_OAUTH_TOKEN }}
```